# Decision guide: reading a 403 or a 502 from a Claude Tag federated request

When a request through Claude Tag's federated agent access fails, the status and the text that Claude reports show how far the request got. Federated agent access covers connections to a gateway, an AWS role, a Google Cloud identity, or an authorization server.

**First question: did the host answer?** HTTP 502 with the reason `upstream request failed` means no. Claude either couldn't connect to the gateway or API, or the connection closed or timed out before a valid response came back. The lack of an answer doesn't prove that the request never arrived, so for a request that changes data, read your logs before asking Claude to retry.

**Second question: who wrote the 403?** If the body is AWS's or Google's own error, rather than a reason starting with "request blocked", the token exchange worked and the API made the refusal. The usual reasons are a missing IAM permission, a Google API with its own OAuth scope requirement, or a VPC Service Controls perimeter.

**Third question, for Google: which API refused?**

| The 403 comes from | Conclusion |
| :- | :- |
| The Google Drive, Calendar, or Gmail API | The OAuth scope is the cause. |
| A Google Cloud API, such as Cloud Storage | The scope is ruled out. Check the IAM permission or the perimeter. |
| A Google API, with the text `Request is prohibited by organization's policy` | A VPC Service Controls perimeter is blocking the call. Add an ingress rule for that API. |